**What should I send my Anthropic account team when our classification is a gray area, and what's our status while we wait?**

Contact them before you go live and describe three things:

- What end customers (your own customers) can enter
- What they see
- How you enforce the limit

While you wait, treat the offering as promptable, meaning one where end customers give Claude open-ended instructions and get open-ended output. Under that classification, each end customer has to be eligible when you first serve them with Enterprise Frontier Safeguards (EFS), and the same rule applies to zero data retention (ZDR). The enforcement detail matters because a limit on instructions or output makes an offering non-promptable only if your product enforces it.